Three skills in Anthropic's law-student plugin respond when a student adds a class to their study profile. A new outline gets scaffolded by `/outline-builder`, a new subject bucket appears in `/flashcards`, and `/cold-call-prep` requests a seat and a topic when it is invoked for that class. These effects are the ones described by the `customize` skill (`/law-student:customize`) in the claude-for-legal repository, which has Claude explain them before saving the change.